**Q: My rate-limit dashboard reads `group_type` through the Anthropic Python SDK. That's still the recommended field, right?**

Not anymore. Version 1.7.0 (2026-09-18) deprecated `group_type` and added `group`, which comes with a `display_name`, to rate limits. Move the dashboard over to `group`.

A second change may be useful while you are editing that code. Version 1.9.0 (2026-09-28) added `include_inherited` and `source` to workspace rate limits. The 1.7.0 change was made to rate limits, while the 1.9.0 additions were specific to workspace rate limits.